Cursor expiry limits how long one pagination walk over a Claude Compliance API local session transcript can last. Local sessions are Claude sessions on users' machines, and Claude Enterprise organizations read their transcripts through the messages endpoint. The cursors of a walk expire 24 hours after that walk's first page. Sending one after that returns 400 Bad Request, with a message telling you to restart without the `page` parameter. The new walk reflects the current retention boundary, so calls that have aged out since the first attempt are no longer included.